**Q: New to this. When I "break" the prompt cache on the Claude API, do I simply go back to paying the normal input price?**

You pay somewhat more than that. When a change invalidates the cache, the part of the prefix it affects is written to the cache again instead of being read from it. A write to the 5-minute cache is billed at 1.25x the input price.

The bigger loss is the read you gave up. A cache read costs only a small fraction of the input price, and that fraction differs by model. For example, it is 0.05x on Claude Opus 5.5 and 0.1x on Claude Haiku 5.5. On Claude Opus 5.5, rewriting tokens therefore costs 25 times what reading them would have, at list prices.